Gabriel leads a team of eight who maintain a dozen repositories, several of which call the Claude API. His defense against stray credentials is a line in the review checklist that says "look for anything sensitive," and reviewers sometimes skim past it.

Secret scanning is the practice that fits. It means regularly checking source control repositories for secrets that were committed by accident. Anthropic lists it among the best practices for Claude API key security, and accidental exposure in public code repositories is one of the most frequent causes of key leaks. Gabriel should make the scan a regular part of the development workflow, repeated over time and not run just once. Done that way, it lets the team catch and prevent the accidental exposure of Claude API keys, along with other sensitive information in the code repositories.